Each Monday morning, a building superintendent reviews his workload: what has just come in, what is due today, what lies ahead and what he has set aside for some later time. He keeps all of it in the Things task manager and would like to run the review from a chat in Claude Desktop.

The Things (AppleScript) extension for Claude Desktop offers seven retrieval tools suited to this kind of review:

- `get_inbox`
- `get_today`
- `get_upcoming`
- `get_anytime`
- `get_someday`
- `get_logbook`
- `get_trash`

Going by their names, `get_inbox` fits his new arrivals, `get_today` the current day, `get_upcoming` the work ahead and `get_someday` the postponed jobs. The remaining three, `get_anytime`, `get_logbook` and `get_trash`, round out the group. The extension reaches Things through AppleScript automation.